**Confirmation on the MCP Inspector's Clear OAuth controls**

The controls that clear OAuth state in the MCP Inspector web client are **Clear OAuth state and disconnect** in the Connection Info panel, the **Clear OAuth** button on a server card, and the **Clear OAuth** header icon. Each one asks for confirmation before acting. The confirmation also states whether the grant, meaning the authorization issued by the authorization server, will be revoked too.